# Decision guide: should a Claude Tag channel rule set the self-hosted environment?

Claude Tag lets an organization run Claude's Slack sessions in a self-hosted environment, on runners inside its network. One place to select it is a channel rule, which attaches a bundle of access to channels whose names match a pattern. These questions show whether a rule fits.

**Do the channels share a naming pattern?** If so, a rule suits the job. With `inc-*`, incident channels start sessions on your runners and the rest stay where they already run. An Owner of the Claude organization has to set it, and only an Owner can change it later.

**Do you want a default for everything else?** Then a rule is the wrong tool, because its pattern needs at least one non-wildcard character to take an environment. Set the environment on the workspace or on the **Slack** page to cover every channel that has no rule or setting of its own.

**Is the environment open to all members?** A rule accepts only an environment that is self-hosted and open to every member of the organization.

**Could any matching channel use these runners safely?** A person who can create or rename a channel can make it match, after which new sessions there can start on your runners. For a rule covering all workspaces, consider channels in every connected workspace. Give each session a fresh container or VM of its own so that transcripts and memory stay unreadable to other channels' sessions.

**What do the rule's bundles contain?** Their connectors might not work when self-hosted. A self-hosted Agent Proxy lets sessions on your runners use the connectors it supports. Federated connections require an Anthropic-hosted environment, and the proxy doesn't change that.